Git worked all morning for an animation studio's asset-sorting agent, and now each request comes back as `403`. The token hasn't changed, and sessions that started later are fine.

One cause to check on self-hosted Claude Managed Agents is the per-session traffic allowance. Each server adds up a session's Git uploads and downloads, and once the total reaches `git.max_session_transfer_bytes` (`CMA_GIT__MAX_SESSION_TRANSFER_BYTES`), it refuses that session's next Git requests with a `403`. The default allowance is `8589934592` bytes, or 8 GiB.

The count isn't a lifetime total, since it starts again from zero each time a sandbox picks up the session. The studio can raise the number, or set `0` to have no limit at all. Any value other than `0` must be at least `1048576`.